A chat bot for a retail chain's operations channel posts a line whenever something happens in the company's Claude organization. Some lines read "performed by null," and the developer suspects missing data. These events come from the Compliance API Activity Feed, where `actor.type` tells who or what acted, and two types point to Anthropic.

`anthropic_actor` means Anthropic acted on the organization, for example through internal tooling. Its `email_address` is always `null`. The field exists to match the shape of `user_actor`, because Anthropic operators are not represented by individual email.

`system_actor` means automated background processing by Anthropic systems, running without a user or customer credential. Its `service` field names the automated process when that is known, and it is nullable.

The bot can print "Anthropic" for the first type. For the second, it can print the `service` value and fall back to a generic label when that is null.